**Q: Test failed. Output has "the engine reported:" and some cryptic lines. Meaning?**

When a Claude Code mod test fails under `claude plugin test`, the output includes a block headed `the engine reported:`. Errors about stubs, the hooks that answer in Claude Code's place, show up there. Two of them point to a wrong or missing stub.

`returned neither { value } nor { deny }` means a stub for a mods API call returned a bare value, and that fails the test. Wrap the value, for example `{ value: 7 }` instead of `7` for `store.get`.

`no implementation for` followed by a name means your mod made that call and no stub answers it. Register one with `on`, using the call's name without the `$.`.